A travel startup has two workloads on Claude Opus 5, both sent with a request for extra speed: a chat window where travelers wait for answers, and a nightly job that drafts itineraries. The team learns that the faster option isn't offered for their Claude Opus 5.6 requests.

The option is fast mode, set with `speed: "fast"`, and Claude Opus 5.6 returns an error for it where it isn't available. Code migrating from Claude Opus 5.5 or Claude Opus 5 has two choices in that case: use Claude Opus 5.5, or move the request to standard speed.

The startup can choose per workload. The chat window could use `claude-opus-5-5`. The nightly job could move to `claude-opus-5-6` at standard speed, which on the Messages API means removing `speed` and the `fast-mode-2026-02-01` beta header if it is sent.